**Settings > Cowork: browser choice**

Settings > Cowork, in the Claude desktop app, is where a user picks which browser Claude uses in Cowork. Anthropic described this choice in the changelog entry "Claude gets its own browser in Cowork," which announced a built-in browser that lets Claude handle the web part of a task without borrowing the user's Chrome browser.